**Train cases and test cases compared on a hillclimb results page**

The Claude API eval workflow divides a hillclimb's cases into splits. The test split is held out: the session that proposes each round's change must not see its content. An extra results page (a static HTML page built beyond `report.html`) therefore treats the two kinds of case differently.

| Content | Train case | Test case |
|---|---|---|
| Grader's reasoning | Shown beside the grade | Judge explanation linked as a file |
| Artifact the grade depends on | Shown inline | Linked, never embedded |
| Other large artifacts | Linked | Linked |
| Transcript | Linked | Linked, never quoted or embedded |

The table has links in both columns, but for different reasons. In the train column the reason is size: transcripts, tool results and large artifacts multiply by cases x reps x rounds when inlined, and the page balloons. A side-by-side transcript view is added only if the user requests it. In the test column the reason is the held-out rule, under which the proposing session never opens, quotes or embeds a test-split transcript, artifact or judge explanation.

Having a script generate the HTML does not relax the test column. The proposing session opens the page to check it and reads everything the script embedded, so an embedded test explanation reaches that session anyway.

The page still reports held-out scores. Nothing it shows about a test case may be used to shape the next change.